The `limits` array in an entry from the Claude API's beta List Workspace Rate Limits endpoint holds the workspace's limiter values for that entry's rate-limit group. Each item has four fields. `type` is a string naming the limiter, such as `requests_per_minute` or `input_tokens_per_minute_cache_aware`. `value` is the workspace's number for it, `org_limit` is the organization's number (or `null`), and `source` says where `value` comes from.